Independent fitness coaches use a workout-plan builder that calls Claude on their behalf. To record whose request is whose, the developer has been prepending each coach's name to the prompt text.

Claude Platform has a feature for attribution, User Profiles, which lets requests be attributed to profiles. The overview at `https://platform.claude.com/docs/en/manage-claude/user-profiles.md` links to the pages that the developer needs, in a natural order:

1. `how-user-profiles-work` says who needs profiles. This is the first read, since it settles whether the product needs them at all.
2. `attribute-requests` has each SDK's code for creating a profile and attributing requests to it.
3. `manage-profiles` has the code for updating and deleting profiles.

If profiles apply, sign-up logic draws on the second page, while changes to a coach's account and account closure draw on the third.